The 4-hour look-back window is the fixed time range that a scheduled SIEM (security information and event management) integration re-reads on every run against the Compliance API Activity Feed. It catches Security posture activities that become queryable late. Run the read as often as your alerts need, for example every 5 minutes. Consecutive runs overlap, so deduplicating on the activity `id` is required.